In a trip-booking agent, users often type "window seat, please" while the agent is still searching flights. The developer wants that detail absorbed into the search underway, without the agent changing course.

With mid-conversation system messages on the Claude Messages API, the app can relay the follow-up as a `role: "system"` message placed after the next tool result. On a supported model such as `claude-opus-5-6`, this lets Claude fold the input into its current work rather than handle it as a new request to switch to:

```json
{"role": "system", "content": "The user added: window seat, please."}
```

Claude Sonnet 5.5 and Claude Haiku 5.5 call for a different placement. On those two models, the user's words go in a `text` block appended after the last `tool_result`, inside the same `user` message.